**Tutorial async loop prints "Claude stopped early: max_tokens". Fix?**

Raise `max_tokens` in the loop's request and run the program again. The Python program in Anthropic's async tool loop tutorial for the Claude Messages API sets it to 1024:

```python
response = client.messages.create(
    model="claude-opus-5-6",
    max_tokens=1024,
    tools=tools,
    messages=messages,
)
```

The line you saw comes from the program itself. It prints `Claude stopped early:` with the stop reason whenever `stop_reason` is neither `tool_use` nor `end_turn`, then ends the loop and leaves that response out of `messages`.

An exit with a 400 error is a separate problem. In that case, take the error's message and look it up in Anthropic's list of async tool errors.